The `stakeholder-summary` skill in the commercial-legal plugin of Anthropic's claude-for-legal repository gives Claude a fixed template for explaining a reviewed contract to a business reader. After the work-product header comes a title line with the counterparty, the agreement type and one of three verdicts:

```markdown
**[Counterparty] [Agreement type]** — [READY TO SIGN | NEEDS CHANGES | BLOCKED]
```

One paragraph then says what the agreement does in business terms, and a second gives the catch that would surprise the stakeholder later. A "What you need to do" checklist follows, and an "Approval" line names who is approving and the expected timing.